The computer use tool on the Claude API gives Claude screenshot, mouse and keyboard control of a desktop, and the application supplies the screenshots. Each one should be encoded as base64 PNG or JPEG. Compressing large screenshots is worth considering as a way to improve performance, and relevant metadata such as a timestamp or the display state should be included. A PNG screenshot is returned in an image block of this shape, written as a Python dictionary in which `encoded_png` holds the base64 string:

```python
{
    "type": "image",
    "source": {
        "type": "base64",
        "media_type": "image/png",
        "data": encoded_png,
    },
}
```